**Does `work.stats()` in Python need a session or work ID?**

*I assumed I'd have to loop over sessions to see how busy our self-hosted Claude Managed Agents environment is.*

No loop is required. The beta stats call reports on the queue of a whole environment, so the environment ID is its only argument:

```python
import os

import anthropic

client = anthropic.Anthropic()

stats = client.beta.environments.work.stats(os.environ["ANTHROPIC_ENVIRONMENT_ID"])
print(f"depth={stats.depth} pending={stats.pending}")
```

Here `depth` is the number of items waiting to be claimed, and `pending` is the number claimed by a worker but not yet acknowledged. Run the script with your organization API key from outside the worker host, since `ANTHROPIC_API_KEY` on that host would be exposed to agent tool calls.